**What attesting does to a manual security control**

A manual control in the Claude Compliance API security posture results passes through an attestation that is in effect. Attesting it as Completed (`completed`) gives the status `attested_completed`, and attesting it as Accepted risk (`accepted_risk`) gives `attested_accepted_risk`. Either one is rated `passed`. With nothing in effect, the `rating` becomes `not_attested`, and the `status` usually has the same name. Some manual controls cannot be attested by anyone. They also carry the `not_attested` rating, yet the Security posture page labels them Descriptive. Their status is `attestation_not_enabled`.